A sourcing coordinator at a manufacturing company has inherited several multi-stage setups in Gem from a colleague who moved teams. Some need their stages revised, some need different enrollments, and one should be retired. He asks whether Claude has any way to reach them.

Gem calls the object in question a sequence, and the Gem plugin in the Claude marketplace lists six tools for it. They belong to the Gem MCP, the connection that brings Gem recruiting data into Claude: `get_sequence`, `get_sequence_tokens`, `save_sequence`, `archive_sequence`, `edit_sequence_enrollment` and `edit_sequence_stages`.

By name, `edit_sequence_stages` matches his stage revisions, `edit_sequence_enrollment` matches the enrollment changes, and `archive_sequence` matches the one he wants retired. The remaining three get a sequence, get its tokens, and save a sequence. He adds the plugin with "Add to Claude" at claude.com/marketplace/plugins/gem.